An owner with only one tool connected still receives a business snapshot, though a partial one, while an owner with the full stack connected receives the full picture. In both cases Claude is told to attempt all available connectors proactively and to locate the data on its own, without asking the user to help find it. These instructions come from business-pulse, a skill in the small-business plugin that Anthropic publishes in anthropics/knowledge-work-plugins.